**Q: As I understand it, the Mute Bot sample in the Zoom plugin mutes itself as soon as it joins but still unmutes on the host's request by accepting it automatically. Is that what it does?**

Yes. The "Mute Bot" example in the Windows Meeting SDK architecture guide of the Zoom plugin (anthropics/knowledge-work-plugins) auto-mutes on joining and auto-accepts host unmute requests. Its `SetupMuteBot()` function gets the audio controller, returns if that pointer is null, registers a `MuteBotAudioListener`, joins VoIP audio and mutes itself:

```cpp
void SetupMuteBot() {
    IMeetingAudioController* audioCtrl = meetingService->GetMeetingAudioController();
    if (!audioCtrl) return;

    audioCtrl->SetEvent(new MuteBotAudioListener(audioCtrl));
    audioCtrl->JoinVoip();
    audioCtrl->MuteAudio(0, true);

    std::cout << "[BOT] Mute bot active - will auto-accept host unmute requests" << std::endl;
}
```

The user ID `0` in `MuteAudio(0, true)` means the bot itself here. `MuteBotAudioListener` is the event listener class that accepts the host's request.